A contractor inherits an old scheduling tool at a dental group and finds that it connects to Zoom with a method that involves no user login and that nobody on staff remembers setting up. The code mentions JWT. The authentication-flows guide in the partner-built Zoom plugin, found in Anthropic's knowledge-work-plugins GitHub repository, strikes JWT out in its flow table, labels it legacy and marks it "DEPRECATED — migrate to S2S OAuth". S2S stands for Server-to-Server. Like JWT, Server-to-Server OAuth is listed as needing no user interaction, and it is the flow that the guide recommends for backends. To migrate, the contractor builds a Server-to-Server OAuth app in the Zoom App Marketplace, notes its Account ID, Client ID and Client Secret, adds the required scopes, and has the tool request 1-hour access tokens from `https://zoom.us/oauth/token`.